**How much do students really use Notability Learn? Any numbers?**

Anthropic's customer story about Notability reports that in the past year students answered 220 million quiz questions in Notability Learn, the note-taking app's Claude-powered study layer. That works out to about 600,000 a day, and every question came directly from a student's own notes. Over the same period students viewed Smart Notes summaries, which Claude builds from audio recordings, more than 1 million times. In April 2026 alone, roughly 273,000 students answered a study question.